**How to work out what Model Improvement covers in Claude Free, Pro and Max**

Model Improvement is the option in Claude's Privacy Settings through which a user on the Free, Pro or Max plan lets Anthropic use their chats and coding sessions to improve Claude. Coding sessions in Claude Code count when Claude Code is used from an account on one of these plans. With the option enabled, the following checks show what Anthropic may use from a given conversation.

**Step 1: Check whether the chat is Incognito.** Incognito chats are left out. Anthropic does not use them to improve Claude, and enabling Model Improvement does not change that.

**Step 2: Count the whole conversation.** For an ordinary chat or coding session, the data that Anthropic may use is the entire related conversation. Any content, custom styles or conversation preferences go along with it.

**Step 3: Include Claude for Chrome.** Data collected while using Claude for Chrome is also part of what Anthropic may use to improve its models.

**Step 4: Set aside raw connector content.** Raw content from connectors, such as Google Drive, is not part of this data. The same exclusion holds for MCP servers, both remote and local.

**Step 5: Look for copied material.** The connector exclusion has an exception. Data from a connector or an MCP server may be included if it was directly copied into the conversation with Claude. A paragraph taken from a Google Drive document and pasted into the chat is therefore something that may be included.